Four categories organize the risks in the equity research report: company-specific, with four to six entries, industry/market, with three to four, and financial and macroeconomic, with two to three apiece. The stated overall count is 8-12 risks, each described in 50 to 100 words, within a section of 600 to 900 words. The initiating-coverage skill in the equity-research plugin of anthropics/financial-services titles this section Risk Assessment.